Keep or discard is the choice that follows a successful dream in Claude Managed Agents (research preview). First, look through the rebuilt memories using the Memory Stores API or the Claude Console; the result behaves like any other memory store in the workspace. If the curation looks right, future sessions can take it as a `memory_store` resource, and the original input store can be swapped out or attached next to it. If it looks wrong, deleting or archiving the store discards it. The store to review is the one referenced by the `memory_store` entry in `outputs` after `status` reaches `completed`.